**`claude plugin validate .` and the `renames` map**

`claude plugin validate .` is the shell command to run after editing `renames`, the map of former plugin names in a Claude Code `marketplace.json`. It rejects a chain that cycles, and it rejects one that ends anywhere other than `null` or a name listed in `plugins`. Both problems produce the error `renames.<name>: chain does not resolve`.

```bash
claude plugin validate .
```